In-house legal teams work with company-specific playbooks, deal with cross-functional stakeholders and apply risk tolerance thresholds that vary. A legal platform powered by Claude was built around those three realities by founders drawing on their own domain expertise. The company is GC AI, one of the founder stories that Anthropic lists in its Founder's Playbook.